Space is the default key for activating voice in Claude Code, and since version 2.1.71 it can be swapped for another. A modifier+letter combo such as `meta+k` causes no interference with typing. The rebinding is made in the `keybindings.json` file, under the keybinding named `voice:pushToTalk`.